Generic answers are what AIs tend to produce when they lack context about a person's work, according to a Claude Academy course for life scientists. The remedy it teaches is to give the AI one's research, methods and goals, and to make that context carry over from one session to the next. The course is AI Fluency for Scientists (beta), and these lessons are grouped under the title "Give AI the context and goals it needs."